An IT administrator counts the single-job bots scattered through his company's chat workspace and wonders whether a more general agent ever replaces that kind of collection.

Boris Cherny, creator of Claude Code at Anthropic, described that happening with Claude Tag. In the Office Hours interview "Building for the model that doesn't exist yet," Ramp's Rahul Sengottuvelu and Austin Ray had just described Inspect, Ramp's internal background agent, and On-call Assistant, its incident tool. Cherny replied that Anthropic has "a bunch of really similar tools internally," and now Claude Tag, which he said sounds pretty similar to Inspect in a lot of ways. By his account Claude Tag is also multiplayer, also proactive, and in Slack, and it has "taken over a lot of these special purpose bots." He asked whether Ramp was seeing the same thing, and Sengottuvelu said it was seeing something similar.